**Worked example: one request through the Claude Tag gateway sample's proxy**

The Claude Tag Custom Gateway sample (anthropics/claude-tag-wif-gateway-sample on GitHub) proxies requests under `/services/{name}/...` to downstream services. Suppose an authorized agent calls such a route on `https://gateway.example.com` with its Claude Tag token in `Authorization`, plus `Accept` and `X-Forwarded-For` headers and a query string that repeats one parameter name.

**The path.** Each proxied segment is decoded, checked for traversal (multiply encoded forms included), and re-encoded to one unambiguous encoding. The upstream URL is built only after that. The check is deliberately conservative and also rejects every character that some class of upstream server is known to rewrite back into a traversal sequence. A ":" in the path would be rejected, because Windows/IIS-style servers strip it with the rest of an NTFS alternate data stream suffix.

**The headers.** `Accept` passes, since the allowlist holds `Accept`, `Accept-Language` and `Content-Type`. `Authorization` is replaced with the downstream credential, so the service never sees the Claude Tag token. `X-Forwarded-For` is dropped, as `X-Real-IP`, `Forwarded` and similar caller-supplied trust context would be. Such headers would arrive over the gateway's credentialed connection and let the agent spoof its network identity.

**The query.** The repeated name reaches the service unchanged, in the same order and encoding, because the query string is forwarded as received. Only characters a URL cannot carry get percent-encoded. The gateway neither reads nor checks the query, which leaves validation to the service.

**A trailing slash.** Had the agent called `/services/{name}` or `/list-services` with or without a final slash, it would get a direct answer either way. The gateway sends no redirect for a slash, since a redirect would name the address the gateway sees, and that can differ from the address the agent called.